**Why a teammate can't open your legal review yet**

If a deal owner can't open the NDA review that Claude wrote for you, check whether the doc has been shared. A review created in Claude Docs is closed to other people until its author shares it. To let the deal owner or another colleague in, the author clicks Share and grants them edit access. The team can then work on the review together inside Claude.